**Q: One agent out of forty crashes during a Claude Managed Agents workflow run. Does everything stop?**

Usually not at the first failure. In Claude Managed Agents (beta), the server usually runs the failed agent once more on a new thread, and the run's other agents keep working in the meantime. If the second attempt fails too, the workflow program (the code the session's agent wrote to coordinate the agents) can either handle the failure or let it end the run.

Watch out for the handled case, because such a run can still end `completed`. Tell the agent that the session runs to report what failed, so that the missing work doesn't go unnoticed.